**Q: Which Claude API latency results need a caveat attached when I share them with my team?**

Two kinds are weaker and should say so. The first is a result measured on a slice of the eval, which is the fallback when the budget can't hold repeated runs on the whole thing. Present it as a direction, such as "faster", rather than as a number. The second is a result from a single run, which is only indicative and should be labeled that way.

Beyond those caveats, every before-and-after result states how many tasks and how many runs back it. A line like "faster on a 30-task slice, two runs of each setup, direction only" lets teammates weigh the evidence, which a bare pair of timings doesn't allow.